**Q: Which redirect URIs does the Claude Desktop on 3P browser fallback need?**

The fallback (`browserFallback`, for gateway and Amazon Bedrock sign-ins that normally use the OS identity broker) needs two kinds. In the Entra ID app registration, under **Mobile and desktop applications**, register the broker's URI for each platform that you deploy to, plus the loopback address:

* Windows: `ms-appx-web://Microsoft.AAD.BrokerPlugin/APPLICATION_CLIENT_ID`, with your registration's Application (client) ID substituted
* macOS: `msauth.com.anthropic.claudefordesktop://auth`
* Browser: `http://127.0.0.1/callback`

The last one has a side effect. Once `http://127.0.0.1/callback` is registered, Entra ID accepts a browser sign-in for that registration on any device. If you depend on brokered sign-in being the only route, leave the fallback off. The fallback requires Claude Desktop 19.28495.1 or later.